A runbook author at a solar installer's quoting assistant has written one instruction for all of Anthropic's messages: "Reply to it." The on-call staff want to know where the reply goes.

The messages are Safety Notices, available through the Safety Cases API, which is in beta and part of the Compliance API. A Safety Notice concerns one or more Safety Cases (cases Anthropic sends for the team to investigate) or the whole organization, and `kind.type` decides the route:

- `response_requested` is a request to respond. The answer is a response to the Safety Case, whose ID is in `case_ids`.
- `question` is a question. The answer goes through the company's Anthropic account team.
- `warning` is a warning.

The runbook should branch on that value and check `respond_by` for a deadline, which is `null` when none is set. It also needs a catch-all entry, since Anthropic can add other kinds.